# Which certificate authorities Claude Code trusts

A certificate authority (CA) signs the certificates that servers present during a TLS connection. Claude Code can draw its trusted CAs from two stores: a set of Mozilla CA certificates bundled with Claude Code, and the certificate store of the operating system it runs on. With no configuration, it trusts both. For that reason, the step for anyone behind a TLS-inspection proxy is to install the proxy's root certificate in the OS trust store.

The environment variable `CLAUDE_CODE_CERT_STORE` selects the stores. Its value is a comma-separated list built from two recognized names: `bundled`, meaning the Mozilla set, and `system`, meaning the operating system trust store. Leaving it unset gives the default, `bundled,system`.

```bash
# Trust only the Mozilla set shipped with Claude Code
export CLAUDE_CODE_CERT_STORE=bundled

# Trust the OS certificate store instead of the bundled set
export CLAUDE_CODE_CERT_STORE=system
```

One fallback applies: when the OS store holds no usable certificates at all, Claude Code uses the bundled set. Terminal sessions can also take `CLAUDE_CODE_CERT_STORE` from the `env` block of `~/.claude/settings.json` instead of from a shell export.

An environment with its own CA has a more direct route as well. Pointing `NODE_EXTRA_CA_CERTS` at the CA's certificate file makes Claude Code trust that authority:

```bash
export NODE_EXTRA_CA_CERTS=/path/to/ca-cert.pem
```

Export these variables before launching Claude Code, because it reads shell variables once at startup.